**Q: I'm sizing the disk for a job that unpacks Artifact ZIPs from the Compliance API. How big can one archive's contents get?**

For a ZIP archive of an Artifact version's files from the Download Code Artifact Content endpoint (`GET /v1/compliance/apps/code/artifacts/{artifact_id}/content` with `multi_file_format=zip`), the `files.json` index has three limits. The `files` list (files that the archive holds) and the `omitted_files` list (files left out) together name at most 21,000 files. None of those files is over 32 MiB. The `size_bytes` values of the entries in `files` add up to at most 1 GiB.

Because `size_bytes` in `files` is measured before compression, the 1 GiB figure describes the unpacked size of the included files.